Tomás is writing a small internal script to read a user profile's key and bucket settings for Claude on Google Cloud's Agent Platform. He copied the request wrapper from another script, which sets no special headers, and wonders what this call needs.

The call he wants is Get Google-Managed Data Controls in the Claude API. Because that endpoint is in beta, every request to it must send `google-managed-data-controls-2026-09-01` in the `anthropic-beta` header. His wrapper has to add that value:

```http
GET /v1/user_profiles/{user_profile_id}/providers/google/data_controls
anthropic-beta: google-managed-data-controls-2026-09-01
```

Two further headers are accepted: `anthropic-version` and `anthropic-workspace-id`. Both are optional strings, so Tomás can include them or leave them out. The `user_profile_id` in the path is the profile's `uprof_...` ID.